A fourth-grade teacher once handed out a worksheet whose word problem used different numbers from the version in her own plan, and half the class noticed before she did. She wants to know what stops that mismatch when Claude builds a lesson package for her.

The `k12-lesson-plan-creation` skill, in Anthropic's GitHub repository anthropics/k12-teacher-skills, handles it with a file called `lesson.json`, the lesson's common baseline. Claude writes it at Step 5a of the skill on every output path, before any document exists. The file fixes what the package contains: the set of documents, every task, support, answer space, vocabulary item, look-for and teacher note, and the exact wording of anything that appears in more than one document. Because the lesson plan, the student materials and the observation template all come from it, they cannot disagree, whichever way they are made.